**Troubleshooting a chat application built on the Anthropic Messages API**

These entries follow the behavior and limits recorded in the evaluation of the Claude Cookbook guide "Retrieval augmented generation", dated July 2, 2024.

**Symptom: the reply ignores what was said in earlier turns.**
The Messages API is stateless, meaning it keeps no conversation between requests. Check what the application sends. Every request in a multi-turn conversation must contain the full history, which covers the previous user messages and the previous assistant messages. Sending only the newest question, or only the user's side, leaves the conversation incomplete.

**Symptom: a stream seems to pause while a tool call is being written.**
Streamed content arrives as deltas, which are incremental updates. A text delta carries a direct update to the text. A `tool_use` delta carries a partial JSON string instead, so one delta should not be treated as a finished JSON document. Gaps between `tool_use` events can be normal, because the model emits one complete key-value pair at a time.

**Symptom: an image that is acceptable on claude.ai is over the limit for the Claude API.**
The two surfaces had different limits in July 2024. An image could be up to 10MB on claude.ai but only 5MB through the API, so an 8MB file fit the first and exceeded the second.

**Symptom: a batch of images fits an API request but not claude.ai.**
For image counts the order was reversed. The API allowed 20 images per request at that time, while claude.ai allowed 5 images per turn.